**`multiplier` and `overrides` in `modelPricing`**

Claude Code's managed `modelPricing` setting (v2.1.242 or later) has two optional fields. `multiplier` on its own gives a flat discount or markup, `overrides` on its own gives per-model rates in USD per million tokens, and the two can be combined. This example sets contracted rates for Sonnet 4.6 and then lowers every figure by 15%, the Sonnet row included:

```json
{
  "modelPricing": {
    "multiplier": 0.85,
    "overrides": {
      "claude-sonnet-4-6": {
        "input": 2.4,
        "output": 12,
        "cacheRead": 0.24,
        "cacheWrite": 3
      }
    }
  }
}
```